**Failed attestation on an automatic control with a passing check**

A Failed (`control_failed`) attestation in effect outweighs a passing automatic check in Claude Compliance API Security posture results: `status` and `rating` both become `failed`, and the attestation is never shown. The other two values have no such power over a passing check. Under Completed or Accepted risk, the control keeps the status from its check (`passed`, `matches_profile` or `exceeds_baseline`) and a `passed` rating. `attestation` is `null` for them as well: always for Completed, and for Accepted risk while the check passes on the accepted value.